# Pre-send checklist for a `user` message that carries Claude tool results

An application that uses async tools on the Claude Messages API assembles messages from several parts: first results, late results for calls that were answered with `status: "running"`, the answer to Claude's `wait` call, and sometimes new text from the user. Run these checks before each request.

- [ ] **No block has both `status` and `is_error`.** The values don't matter. A serializer that always emits `is_error: false` breaks this rule once `status` is added.
- [ ] **Every `failed` result has text.** Its `content` must be text and can't be empty, exactly as with `is_error: true`.
- [ ] **The request isn't part of batch processing if any block has `status`.** There, the field isn't allowed at all. Elsewhere, `completed` or `failed` is fine on the first result of any tool that the application runs, and such a call doesn't require the wait tool.
- [ ] **The wait answer is an ordinary `tool_result` block.** It's never a running result, and it travels in the next `user` message with the late results.
- [ ] **User text comes last.** A user message that arrives during a held `wait` call ends the hold. One message then carries the wait answer, any late results, and finally the user's words.
- [ ] **The recommended instruction is appended when needed.** If the user interrupted and a call stays running, Anthropic recommends ending the wait answer's `content` with a space and this text:

```text
If a message from the user follows that you have not answered and it needs a tool call, make that call now. Otherwise write your reply in a response with no call, even if you can only say that the work is still running. Do not call wait in that response.
```